The `github.com/anthropics/anthropic-cli/v2/cmd/ant` package is what you pass to `go install` to install `ant`, the CLI for signing in to the Claude API, from source. Go 1.26.11 or later is required.

```bash
go install github.com/anthropics/anthropic-cli/v2/cmd/ant@latest
```

The binary is placed in `$(go env GOPATH)/bin`. If that directory isn't on your `PATH` yet, add it:

```bash
export PATH="$PATH:$(go env GOPATH)/bin"
```